Part numbers at a salvage yard look like `BR 22/7#L`, and the developer of its parts-lookup site wants to reuse them as labels when sending thousands of fitment notes to Claude for bulk cleanup. In the Message Batches API, that label is the `custom_id`, the unique identifier attached to each request, and its format is restricted to this pattern:

```
^[a-zA-Z0-9_-]{1,64}$
```

A `custom_id` therefore holds 1 to 64 characters, drawn only from letters, digits, hyphens and underscores. An empty string fails, and so does anything longer than 64 characters. `BR 22/7#L` fails on the space, the slash and the hash sign. Values such as `BR_22-7-L` or `my-first-request` are valid. Since the rewriting could collapse two part numbers into one label, the developer also checks that the results stay unique.